Halfway through a refactor of a mobile app, Kofi realizes that Claude Code has been following an approach he doesn't want. His habit is to quit and start a fresh session, explaining the project all over again.

Claude Code has a feature meant for this moment: the rewind menu, which is used to course-correct a session. When Kofi notices the work heading the wrong way, the rewind menu is the steering tool to reach for. It serves a different purpose from plan mode, which scopes the work, and from directed compaction, which keeps what matters in session summaries. All three are taught in Claude Code in Action, a Claude Academy course for developers who already use Claude Code for single prompts and want longer, less supervised sessions.